Does your local Model Context Protocol (MCP) server write out state or delete lock files as it exits? Then it has only a brief window for that work when it runs under Claude Code. It must respond to the shutdown signal of its platform, which begins with `SIGINT` on macOS and Linux and with a closed stdin on Windows, and complete the cleanup before being forced to stop. This signal, short wait and forced stop are how Claude Code disconnects a stdio server, for instance at the end of a session.